**Thinking blocks across a `passthrough` user profile switch**

Thinking blocks hold a model's earlier reasoning in a Claude API conversation. After a switch to or from a `passthrough` user profile ID, the API can drop them, just as it drops thinking blocks that come from another account. A `passthrough` user profile represents a company that buys API access from you. Your first requests with such an ID count as a switch for any conversation that customer already has under way, so expect dropped blocks there. That is no reason to delay: send the ID anyway.